It may look redundant to map an ID to itself, but self-hosted Claude Managed Agents calls for exactly that in one situation. The server uses Google Cloud (`vertex`) or Microsoft Foundry (`foundry`), the model is newer than the server's release, and your account uses the Claude API ID, the kind of ID that agents use to name models. Put that ID on both sides of the mapping in `model_id_overrides`, and follow the change with a server restart.